**I want only the managed agents my team created during one time window. Do I have to download everything and filter it myself?**

No, the List Agents endpoint (`GET /v1/agents`) in the Claude API's Managed Agents beta can filter by creation time for you. It takes two optional query parameters, both strings in date-time format. `created_at[gte]` sets the lower bound and returns agents created at or after that time. `created_at[lte]` sets the upper bound and returns agents created at or before that time.

Both bounds are inclusive. An agent whose `created_at` is `2026-03-15T10:00:00Z` matches when either parameter is set to exactly that timestamp. If you query back-to-back windows that share a boundary time, an agent created at that instant matches both windows.